A planner is meeting a retired couple next week to talk about their wills and taxes. He cannot remember which of the items from their last conversation were ever completed, and their estate documents sit in a different system from his notes.

In the Claude for Financial Advisors plugin for Claude Cowork, the `estate-and-tax-brief` skill prepares a meeting-ready estate and tax brief for a household. The brief opens with what was discussed and actioned since the last meeting, taken from the CRM, the firm's client relationship system. The CRMs named for this skill are Wealthbox, Redtail and Salesforce. The skill also pulls in the household's estate plan. The brief is information for the planner to use: the plugin is not investment, legal, or tax advice, and he gives the advice.